BrightHire is a listing in the Claude marketplace, found at claude.com/marketplace/plugins/brighthire. The page carries an "Add to Claude" link, which is how it is added to Claude. Its one-line description states what it is for: "Search, summarize and analyze hiring data." That gives it three jobs, namely finding hiring records, condensing them and examining them.